**The accumulation contract, event by event**

The accumulation contract pairs three Claude Messages API streaming events with three client actions for building a tool call's input:

| Event | Action |
| --- | --- |
| `content_block_start` with `type: "tool_use"` | `input_json = ""` |
| `content_block_delta` with `type: "input_json_delta"` | `input_json += event.delta.partial_json` |
| `content_block_stop` | Parse the accumulated string, with a guard |

It applies with and without `eager_input_streaming`, the tool field that enables fine-grained tool streaming. The guard matters because fine-grained fragments are unvalidated and may not add up to valid JSON.